**A conversation about echoed URLs in a Claude agent**

Two engineers were configuring an agent on the Claude Messages API. It had the web fetch tool, which retrieves only URLs seen earlier in the conversation, plus web search and several client-side tools that their application executes.

"Claude's own output isn't an allowed source," Priya said, "so a URL it writes is out."

"Unless one of our tools repeats it," Tomas answered. "Client tool results count by default, even when they echo Claude's text. Our `run_code` tool returns whatever Claude's code prints."

Priya proposed a `url_sources` filter: `"client_tool_results": {"type": "except", "tools": [{"type": "tool_reference", "name": "run_code"}]}`.

Tomas agreed that it excluded `run_code`, then raised two gaps. Another tool could quote Claude's input in an error message. Also, under `"except"`, any tool they added later would count as a source, which `"only"` would prevent. They turned client results off entirely and limited server results to search:

```json
{
  "tools": [
    { "type": "web_search_20250305", "name": "web_search", "max_uses": 3 },
    {
      "type": "web_fetch_20260318",
      "name": "web_fetch",
      "url_sources": {
        "client_tool_results": { "type": "none" },
        "server_tool_results": {
          "type": "only",
          "tools": [{ "type": "tool_reference", "name": "web_search" }]
        }
      }
    }
  ]
}
```

"Keep `web_search` in `tools`," Tomas added. "Each `tool_reference` name has to match a tool there, a server tool for this key and a client tool for `client_tool_results`, or the request fails."

Priya asked about filtering user messages. The `user_input` key takes only `"all"` or `"none"`, he said. The two tool-result keys also take `"only"` and `"except"`, and server filters name `web_search` or `web_fetch`.